**No menu on the attestation's line?**

An ended attestation on an automatic or information-only control shows a trash-icon button at the spot where other attestations have an actions menu, and some other attestations do the same. Either route is open to a member who can attest on the Security posture page in claude.ai, from the control's details. Both lead to clearing, labeled **Clear attestation** in the menu, which deletes the comment irreversibly.